Last month Jonas gave the QA channel access to the payments repository, picking it directly for that channel without a bundle. Now he wants Claude to stop pushing there and only read. In Claude Tag this is the **Read-only** level, and an Owner or Claude Tag admin sets it on the GitHub page: **Organization settings > Claude Tag**, under **Claude's access**, **Claude's connectors** tab, **GitHub**.

For a repository not yet picked, one pass is enough. In the place's **Access** column, select the repository, select **Read-only** in the menu beside it, and click **Save changes**.

Since the payments repository is already picked, Jonas needs two saves. He clears it and clicks **Save changes**. He then selects it again, chooses **Read-only** in the menu beside it, and clicks **Save changes** once more. The level takes hold only if no other grant gives that channel write access.